A stock-photo tagging service deducts one credit whenever its agent's batch job reports that it is running. A photographer complains about losing two credits for a single upload.

The billing code listens to `workflow_run.status_running`, which Claude Managed Agents (beta) sends for sessions whose agent has dynamic workflows turned on. One workflow run can produce it more than once: when the run starts, which can be a while after `workflow_run.created`, and again when the run resumes after a pause at the session's budget. A resume after an interrupt might not send it.

Since the event includes `workflow_run_id`, the service can record the IDs it has already charged and skip repeats. Its state tracking must also avoid assuming that running comes first, because a run that is idle from the start might get `workflow_run.status_idle` ahead of it.